`json_body()` attaches a JSON request body to a call made with one of the client's HTTP methods in the Anthropic Rust SDK, which is in beta. Those methods, such as `get()` and `post()`, call an endpoint by its path, and they are meant for endpoints that the SDK has no method for. In this example the body is an object with a `name` key, the path is `/v1/widgets`, and the result is read as a `Value`:

```rust
let body = json!({ "name": "my-widget" });
let widget: Value = client.post("/v1/widgets").json_body(&body).await?;
```